**On-call runbook: stalled jobs in a Claude API agent with server and client tools (Python)**

This agent combines `web_search`, a server-executed tool, with a user-defined client tool that queries our inventory. Anthropic executes the search and we read its results. For the inventory tool, we are responsible for both execution and the agentic loop, the cycle of running tools and sending results back. When a job stalls, look up the last `stop_reason` in the log.

**`"pause_turn"`.** Claude was still iterating when the server-side loop reached its iteration cap, and the API returned this value where `"end_turn"` would otherwise appear. The job is incomplete and must not be marked done. Send the conversation again with the paused response included, and Claude resumes where it left off.

**`"tool_use"`, with a `server_tool_use` block that has no result.** Claude called the search and the inventory tool in one group of parallel calls, and the API handed control back before running the search. Run the inventory call and return its `tool_result`. The API runs the pending search after that. Do not build a `tool_result` for the search, since server tools never take one from the application.

**`"end_turn"`.** Claude finished its turn, so look downstream for the stall.

The worker's dispatch follows the same table. The three helper functions are our own:

```python
if stop_reason == "pause_turn":
    resend_with_paused_response()
elif stop_reason == "tool_use":
    run_client_tools_and_return_results()
else:
    finish_or_escalate(stop_reason)
```

The last branch also receives values such as `"max_tokens"` and `"refusal"`, which need their own handling.